Two developers at a fintech firm, Mei and Oskar, keep arguing about which AI helper the team should standardize on, since each works better with a different one. JetBrains' design suggests they may not have to settle it. According to Anthropic's case study on JetBrains, the company's multi-agent approach acknowledges that different developers have different preferences and that different tasks may call for different AI capabilities. JetBrains therefore supports multiple agents, such as its own Junie and the third-party Claude Agent, within a consistent interface, so developers keep the integrated experience of their IDE. The case study also ties Claude Agent to JetBrains' philosophy of using the best innovations, whether developed internally or with Anthropic, to give developers best-in-class tools and the power of choice.